The setup script for a real-estate listing checker opens with twenty lines that search the machine for a browser, give up, and export a guessed path. Its author wrote them after typing a browser command in the agent's shell and getting nothing back.

In a cloud sandbox of Claude Managed Agents (beta), those lines are unnecessary. Chromium is installed at `/opt/pw-browsers/chromium`, and the shell command failed because that browser is not on `PATH`. The sandbox sets the environment variable `PLAYWRIGHT_BROWSERS_PATH` to `/opt/pw-browsers`, so the pre-installed packages of Playwright, the browser automation library, locate Chromium with no configuration.

The author can delete the search and let the agent drive the browser through the pre-installed Playwright for Python or Node.js. Python scripts should run with `python3`, the interpreter that the Python package is installed for. Installing another Playwright version would send it looking for a missing browser build.